**Pseudonymisation with the Redacta plugin**

Redacta is a plugin listed on the Claude marketplace at claude.com/marketplace/plugins/redacta. It pseudonymises patient identifiers and personally identifiable information (PII) in text, and it can restore them afterwards. The work is done on-device.

To pseudonymise, in Redacta's case, means to take an identifying value out of a text and put a labelled token in its place. The surrounding words stay, and the token stands where the identifier used to be. The plugin's listing gives the purpose of this substitution: the resulting text can be "safely shared or processed by AI."

Among the patient identifiers and personal data that Redacta replaces are the following:

- NHS numbers, which are checked with Modulus-11 validation
- names
- dates of birth
- MRNs (medical record numbers)
- emails
- phone numbers
- postcodes

The substitution is not permanent. Redacta is fully reversible via a token map, which is the means by which tokens are turned back into the identifiers they replaced. The plugin therefore works in two directions. In one, identifiers such as a name or a date of birth become labelled tokens. In the other, the token map allows those original values to be restored. The listing's summary line opens with both directions: "Pseudonymise patient identifiers and PII in text, and restore them".